An orthopedic surgeon designing an NIH-funded implant trial expects most volunteers to come from one clinic whose patients are mainly men, and he asks his protocol writer whether the makeup of the enrolled group is simply his choice.

The writer points to Section 5.1, Inclusion Criteria, of the NIH/FDA protocol template in the clinical-trial-protocol skill from Anthropic's anthropics/healthcare repository. It states that women and members of minority groups must be included in accordance with the NIH Policy on Inclusion of Women and Minorities as Participants In Research Involving Human Subjects. The template uses "must" here, where many of its other instructions say "should." Section 5.2 adds that excluding a specific population, such as women or minorities, needs a clear and compelling rationale and justification. The surgeon writes his inclusion criteria with that NIH policy in view.